Thirty days of data retention is the default requirement for Claude Opus 5.6. An enterprise can avoid that default only if it is eligible, and only for its own internal use or for products in which users have no ability to prompt Claude. In those cases Opus 5.6 can run under Zero Data Retention (ZDR), the arrangement that Claude Opus 5 is compatible with.